The `transcript` object inside `media_params` configures transcription in a Zoom RTMS media handshake. The example in the RTMS lifecycle guide of the partner-built Zoom plugin (anthropics/knowledge-work-plugins) sets three fields: `content_type: 5` means TEXT, `src_language: 9` means English, and `enable_lid: false` holds the language fixed so that it does not switch automatically.

```javascript
transcript: {
  content_type: 5,          // TEXT
  src_language: 9,          // English
  enable_lid: false         // Fixed language, no auto-switch
}
```